**One typo in the sandbox policy**

Priya runs IT for a game studio and pushed a Claude Code policy to forty laptops. Afterward she spotted one bad value among the sandbox options and feared the entire sandbox configuration had been thrown out.

The answer depends on the Claude Code version. Managed settings are the policy an organization deploys to every developer's machine, and their `sandbox` block configures the sandbox. Claude Code v2.1.283 or later validates each field in that block separately, so one invalid value doesn't cause the whole block to be dropped. The warning names the invalid field and states what happens to it, which tells Priya exactly what to fix.

Laptops on versions before v2.1.283 behave differently. When a value outside `credentials` is invalid, those versions drop every `sandbox` field except `credentials`. Priya should look at the older machines first and correct the value.